An inspector at a furniture hardware plant hands over two defect reports for investigation. One never says which requirement the part failed. The other says only that the finish "looks dull," with nothing measured.

The `root-cause-capa` skill in Anthropic's Claude for Manufacturing plugin treats these differently. For the first, the nonconformance report (NCR) is missing its cited requirement, so the skill blocks and points back to `ncr-writeup`, the skill that hands the NCR over.

The second finding is subjective. With no measured characteristic, the statistical process control (SPC) check cannot run. The skill tells Claude to skip that check and say why, rather than substitute an impression. This fits its rule "Compute, do not eyeball": control limits, run rules and group comparisons are calculated in code, and the skill interprets the computed result.